A conference app has the keynote description ready, while room assignments come from a schedule lookup. Its developer wants one answer crediting both. With the Anthropic Python SDK and the Messages API, both travel as `search_result` blocks (citable content with a source and title) in one call:

```python
client = Anthropic()

schedule_tool = {
    "name": "search_schedule",
    "description": "Search the conference schedule",
    "input_schema": {
        "type": "object",
        "properties": {"query": {"type": "string"}},
        "required": ["query"],
    },
}

def result(source, title, text):
    return {"type": "search_result", "source": source, "title": title,
            "content": [{"type": "text", "text": text}],
            "citations": {"enabled": True}}

response = client.messages.create(
    model="claude-opus-5-6",
    max_tokens=1024,
    tools=[schedule_tool],
    messages=[
        {"role": "user", "content": [
            result("https://example.com/keynote", "Keynote", "The keynote covers urban farming."),
            {"type": "text", "text": "What is the keynote about, and where is it?"},
        ]},
        {"role": "assistant", "content": [
            {"type": "tool_use", "id": "toolu_01A09q90qw90lq917835lq9",
             "name": "search_schedule", "input": {"query": "keynote room"}},
        ]},
        {"role": "user", "content": [
            {"type": "tool_result", "tool_use_id": "toolu_01A09q90qw90lq917835lq9",
             "content": [result("https://example.com/rooms", "Rooms", "The keynote is in Hall B.")]},
        ]},
    ],
)
```

The three messages hold the pre-fetched result with the question, the tool call, and the tool's reply. `tool_use_id` matches the `id` of the `tool_use` block. Every search result enables citations, because mixed settings cause an error, and the `tool_result` holds only `search_result` blocks, because other types beside them fail validation.